Access errors from the organization webhooks API (Claude API, beta, `/v1/organizations/webhooks`) are split across two status codes. A `404` is returned when the request uses a kind of credential that these requests don't accept. A `403` is returned when the account's organization role doesn't include the permission that the request needs, and the error names that permission. The accepted kinds are an Admin API key, an access token with the `org:admin` scope, and a personal or service account key scoped to the organization.